A karaoke-room chain has branches in Osaka, Sydney and Singapore, with an AWS stack in each city. Its song-recommendation bot uses Claude, and the developer assumed that each stack could route straight to its own region.

None of the three offers that. For the Messages API on Claude in Amazon Bedrock (`bedrock-mantle`), direct single-region routing without an inference profile is labeled "In-region only". In Asia Pacific, just Tokyo (`ap-northeast-1`) and Melbourne (`ap-southeast-4`) have the label.

The chain's regions offer these options:

- Osaka (`ap-northeast-3`) lists Global and JP, the inference profile that routes within Japan.
- Sydney (`ap-southeast-2`) lists Global and AU, the Australian profile.
- Singapore (`ap-southeast-1`) lists Global alone, as do Seoul, Mumbai, Hyderabad and Jakarta.

Global routes dynamically across all available regions. For direct routing, the developer would send calls to Tokyo or Melbourne.